The single-select enum with titles in SEP-1330, a Model Context Protocol (MCP) proposal created 2025-08-11, is the standards-compliant replacement for the legacy `enumNames` array in elicitation schemas. It lists options under `oneOf`, each with a `const` value and a `title` for display.

```json
{
  "type": "string",
  "title": "Color Selection",
  "description": "Choose your favorite color",
  "oneOf": [
    { "const": "#FF0000", "title": "Red" },
    { "const": "#00FF00", "title": "Green" },
    { "const": "#0000FF", "title": "Blue" }
  ],
  "default": "#00FF00"
}
```

`default` takes the `const` value, `"#00FF00"`, not the title. The SEP is preserved as history, with the current specification authoritative.